A meal-planning assistant should remember that a household dislikes mushrooms. Its developer, porting it to Claude Managed Agents on Amazon Bedrock (beta), looks in the sandbox for a folder of saved notes and finds nothing.

On Amazon Bedrock, a memory store isn't mounted as a directory. The agent works with memories through a toolset: add the memory toolset, `memory_toolset_20261030`, to the agent's tools.

A permission policy decides whether tool calls need approval, and this toolset's default is `always_allow`. With that default the assistant writes memories, and also deletes them, without anyone's approval. If a person must approve those calls, set this value on the toolset's `default_config.permission_policy` and on each `configs` entry that names another policy:

```json
{"type": "always_ask"}
```

Under `always_ask`, each call waits for approval, so the application must then respond to confirmation requests.